"Custom UI instability" is the third topic on the Android Common Issues page that ships with the meeting-sdk skill of the partner-built Zoom plugin for Claude. For an Android app whose custom interface on the Zoom Meeting SDK is unstable, the page says to validate default UI parity first. It also says to re-check the ordering of event registration before rendering operations, and to guard against user stream references that are null or late.